"The dashboard says more people used Claude in Slack yesterday than we have seats. Is it broken?" An operations manager at a media agency sends this to the engineer who built the report on Get Activity Summaries, `GET /v1/organizations/analytics/summaries`, for their Claude Enterprise organization.

Nothing is broken. The three Claude Tag fields, `claude_tag_daily_active_user_count`, `claude_tag_weekly_active_user_count` and `claude_tag_monthly_active_user_count`, count distinct Slack users, and they include people who never linked a Claude account. Because of those unlinked users, a Claude Tag count can be higher than `daily_active_user_count` (users with token consumption that day) and higher than `assigned_seat_count` (seats currently assigned to members).

The engineer should remove any validation rule that caps the Claude Tag numbers at the seat total, and note on the dashboard that the unit is Slack users, linked or not. The endpoint requires an API key with the `read:analytics` scope.